**Q: I assumed that every tool in a Messages API agent is something I have to write and host. So if I want Claude to search the web or run some code, I need to build my own search backend and my own place to execute code, right?**

No. Anthropic provides both of those as tools for the Messages API: web search and code execution. You add them to your agent, and both run on Anthropic's side rather than on your own systems.

They aren't the only tools that Anthropic provides. Computer use is another, best kept for software that has no other way in, and Anthropic's Tool reference lists the full set of provided tools.